**Q: In my experience the tricky ones are small private biotechs and molecules that change names when they're out-licensed. How does asset-comps handle those?**

The asset-comps skill (Anthropic's anthropics/life-sciences repository) addresses both during competitor enumeration. It notes that private companies and academic sponsors often have no public filings, so it directs Claude to conference abstracts, sponsor pipeline pages and recent review articles for their programs.

For licensed and partnered programs, the same molecule can carry a different code name and sponsor in each region. Those are recorded as `aliases`, so that the molecule is counted once.

One more group a US-centered ClinicalTrials.gov search can miss is also on the list: generics and biosimilars of the standard of care that could arrive before the likely launch of the subject asset, the drug under analysis.